Claude Security augments existing static analysis and dependency scanning, according to Anthropic's AI-native SDLC playbook (August 21, 2026). Deterministic checks stay in CI, and the model-driven scan covers the context-dependent vulnerabilities those checks are not built to find. Fixes reach production through the PR review gate and branch protection, not from the scan itself. Which repositories are connected, who holds a scan seat, and the spend limit are all set centrally by admins. The scan history acts as an audit record of what was found, fixed and consciously accepted.